**`organization_principals` in the Claude Tag sample gateway**

An `organization_principals` entry in `config.yaml` makes the sample gateway for Claude Tag's federated agent access accept every subject that starts with your **Subject prefix**, `wimse://identity.anthropic.com/org/<your organization ID>/agent/`. This is the minimum form of the subject check, the test of which agent a token identifies. Choose it when keeping a list of pinned agent subjects current isn't practical.